# How plugin connectors appear in Claude Desktop on 3P

An organization that wants a plugin to give Claude a remote MCP server in tasks, chats, and Code sessions can have the plugin declare that server itself. The declaration goes in the plugin's `.mcp.json` file, and Claude Desktop on 3P turns each declared server into a connector. This works for plugins from the organization's marketplaces and for plugins that users added, and the server is usable in the sessions that load the plugin.